OAuth authentication in the MCP connector (beta) of the Claude Messages API works by passing a token you already hold. For a Model Context Protocol (MCP) server that requires OAuth, finish the OAuth flow before making the API call, then place the access token in the server definition. Refreshing it as needed is also the developer's job.

```json
{
  "type": "url",
  "url": "https://example-server.modelcontextprotocol.io/sse",
  "name": "example-mcp",
  "authorization_token": "YOUR_TOKEN"
}
```